An investment committee member sees that a company's earnings were adjusted upward in a file called "final_v3" and cannot tell why, on what evidence or when. The datapack-builder skill in the investment-banking plugin of Anthropic's financial-services GitHub repository addresses these gaps with its documentation and assumptions checks, Step 5.5.

Every normalization adjustment, meaning a change that takes a reported figure to an adjusted one, must be documented with a rationale. Source citations must be included as document page numbers, URLs or data source references. Assumptions must be clearly stated and reasonable. The filename must include the company name and date, and Step 6.2 gives the pattern for saving the workbook:

```
CompanyName_DataPack_YYYY-MM-DD.xlsx
```